`claude-api-federation` is the display name given below to the Microsoft Entra app registration that acts as the Claude API audience for Workload Identity Federation. Three Azure CLI commands build it. The first creates the registration and stores its `appId` in `APP_ID`. The second sets the `api://` identifier URI and requests v2.0 access tokens. The third creates the service principal, which makes the audience resolve in the tenant.

```bash
APP_ID=$(az ad app create --display-name claude-api-federation --query appId -o tsv)

az ad app update --id "$APP_ID" \
  --identifier-uris "api://$APP_ID" \
  --set api.requestedAccessTokenVersion=2

az ad sp create --id "$APP_ID"
```